**Q: I'd assume a company with as many agents as Ramp has one central AI team that builds all the automations. Correct?**

Not according to CTO Rahul Sengottuvelu, who said on Anthropic's "Office Hours with Boris Cherny" that the work has been "surprisingly, very decentralized," and that Ramp is very happy about that. Some teams do maintain abstractions. The team behind Inspect, Ramp's background agent, maintains one that he called a bedrock for a lot of the automations.

Competing harnesses also exist, and Sengottuvelu said Ramp wants more of that. "All we can do is build a great product, so other teams are incentivized to build on top of us," he said. Ramp has tried to keep a culture of not preventing anybody from doing what they want.